Amara owns the marketing data at her company and wants to tell her colleagues that they can start asking the new AI agent their questions. Her manager asks how they will know it is ready for that audience.

Anthropic's data team settles this by gating launches per domain. A domain owner can't announce the analytics agent to their stakeholders until their slice of the eval set, the offline question/answer tests covering their area, clears a threshold. The team initially used ~90%. The reason it gives is timing: the gate forces fixes to the reference docs, which describe the domain's tables and pitfalls, before users see the failures. Under this rule Amara would run the marketing slice, repair the docs behind any misses, and announce only once the pass rate clears the bar.